For coding work inside the development environment that Salesforce calls its own, the default model is Claude. That environment is named Agentforce Vibes. Anthropic's case study "Re-engineering how a global enterprise builds itself" records this role for Claude alongside Claude Code's position as the primary AI agent for Salesforce engineering.